**`cancel_initiated_at` and `archived_at`**

`cancel_initiated_at` and `archived_at` are fields of the `MessageBatch` object in the Claude Message Batches API, and each is an RFC 3339 datetime string or null. `cancel_initiated_at` gives the time at which cancellation of the batch was initiated, and it is specified only if cancellation was initiated. `archived_at` gives the time at which the batch was archived and its results became unavailable.